**Q: Does ClickHouse ship AI agents to its customers, and what does it build them with?**

A: It does. ClickHouse co-founder and CTO Alexey Milovidov said in "The Claude Code guide for startups" (August 20, 2026) that the database company built its own AI agents into its product, and teams interact with them directly. He named two of them: an agent in the SQL console and an AI SRE. ClickHouse uses Claude Code to build and iterate on these agents. In Milovidov's words, "The tooling that powers our customers' AI experiences is, in part, built with AI."